Every few months, infrastructure administrator Farah copies a static API key into the configuration of a dozen Java jobs that call Claude, and she is tired of the chore. She would like the jobs to authenticate through the identity provider they already use, with each one tied to the right workspace.

Workload Identity Federation in the Anthropic Java SDK is the feature to adopt. Version 2.28.0, released 2026-05-04, added it to the client along with interactive OAuth and auth profiles. That release also added support for setting headers via the environment.

The workspace requirement pushes her one version further. Version 2.29.0, released the next day on 2026-05-05, allowed targeting a workspace for the OIDC federation token exchange. Farah should standardize the jobs on 2.29.0 or newer, since 2.28.0 predates workspace targeting.